An out-of-date line near the top of a transcript invites correction in place, for example swapping an old directory path for the current one. On Claude API models with preserved thinking, including Opus 5.5+ and Sonnet 5.5+, that correction is an edit, and the `thinking` blocks after it no longer match the record in their `signature`. The stale line should stay, while a fresh message at the end reports the change, as in "Primary working directory: /repo/worktrees/x (was /repo)". After the first announcement of session facts, only such deltas are sent.